Marcus inherited two scripts that both fetch skill files from the Claude API. One puts a long number such as "1759178010641129" in the URL, and the other uses a version ID. He wants to merge them and cannot tell which form is correct.

Each form is right under its own condition. The Download Skill Version Content endpoint (beta), `GET /v1/skills/{skill_id}/versions/{version}/content`, normally expects the `version` path parameter to be the skill version's version ID. The exception is a request that carries the `skills-2025-10-02` beta header: such a request addresses versions by their Unix epoch timestamp instead, which is what the long number is.

For the merged script, Marcus has to match the value to the header. With `skills-2025-10-02` present he supplies the timestamp, and without it he supplies the version ID.